**Questions and answers on SaaS review in claude-for-legal**

*What is saas-msa-review?*
It is a skill in the commercial-legal plugin of Anthropic's claude-for-legal GitHub repository. The `/commercial-legal:review` command loads it when a SaaS or subscription agreement is detected, and it concentrates on terms such as auto-renewal mechanics, price escalation, data portability, uptime SLAs and subprocessor rights.

*Does it tell Claude to contest every unfavorable clause?*
No. The skill compares SaaS vendors, large ones in particular, to airlines: they negotiate their paper about as willingly as airlines negotiate ticket terms. Claude is therefore told to pick battles, and to pick them according to the team's playbook, which is kept in the plugin's CLAUDE.md configuration file.

*Do small and large subscriptions get the same treatment?*
They do not. Effort is calibrated on contract value and on switching cost. The skill's own example gives a lighter touch to a $5K/year tool that has easy alternatives than to a $500K/year platform the company will build on top of.

*What happens to the renewal date once Claude finds it?*
The renewal date and the notice window, which is the period for giving notice of cancellation before renewal, are handed off to another skill named renewal-tracker. That skill has a register of renewals with a defined set of fields.

*Where is the register's format defined?*
The full schema is in `skills/renewal-tracker/references/renewal-register.yaml`.